**Q: So I've got a Zoom Video SDK client initialized in my Next.js app, great. What's the actual order of steps for getting into a session?**

Fetch a signature, join, then get the media stream. That is the order in the App Router example from the Zoom plugin, a partner-built Claude plugin in Anthropic's knowledge-work-plugins repository. The client POSTs the topic and role to its own `/api/signature` route, passes the returned signature (a server-generated JWT) to `client.join`, and calls `client.getMediaStream()` once the join has completed.

```tsx
const res = await fetch('/api/signature', {
  method: 'POST',
  headers: { 'Content-Type': 'application/json' },
  body: JSON.stringify({ topic, role: 1 }),
});
const { signature } = await res.json();

await client.join(topic, signature, userName);
const mediaStream = client.getMediaStream();
```

The same `topic` value goes to both the signature request and `join`.